Every morning, an open-source maintainer writes out the same sentence asking Claude Code to show the project's pull requests. Her connected GitHub server, named `github`, offers a ready-made prompt for this called `list_prs`, and it needs no extra input.

Claude Code makes the prompts of Model Context Protocol (MCP) servers available as commands. A prompt without arguments runs when she types its command alone:

```text
/mcp__github__list_prs
```

The command follows the pattern `/mcp__servername__promptname`, with double underscores between the parts. If she forgets the name, typing `/` brings up the available commands, where MCP prompts are listed as `/servername:promptname (MCP)`. Prompts that take input work the same way, with the arguments placed after the command and separated by spaces.